**I changed the permissions for our local Microsoft 365 connector in Claude Desktop, but someone else runs Microsoft Entra. Is there a quick way to get her to approve them all?**

Yes. As soon as the connector's **Access** field (the form's label for the `scope` field) differs from the default scopes, the form shows a link named **Approve in Microsoft Entra**. A Microsoft Entra administrator can use that link to consent to everything under **Access** at once. Click **Copy link** to copy it, then send it to her.

The admin console shows the link. The in-app configuration window shows it too, in Claude Desktop 20.10192.0 or later. If you can't see it, check that **Access** really differs from the defaults and, for the in-app window, check your app version.